Claude Opus support for interleaved thinking, meaning reasoning between tool calls, varies by platform in the Messages API. Six versions are Available on Claude Models on Google Cloud (Google managed) and Microsoft Foundry (hosted on Anthropic): Claude Opus 5.6, Claude Opus 5.5, Claude Opus 5, Claude Opus 4.8, Claude Opus 4.7 and Claude Opus 4.6. Microsoft Foundry (hosted on Azure) lists half as many, namely Claude Opus 5.5, Claude Opus 5 and Claude Opus 4.8.